**Bringing along files that users added to projects**

Files a user added to their projects may be stored inside one of the folders named in the `allowedWorkspaceFolders` setting. An administrator copying Claude Desktop on third-party (3P) data to a new device checks each listed folder when the app is version 20.24353.0 or later. The thing to look for is a `Claude/Projects` folder created by the app, and every one found is copied to the identical path on the new device.